**Q: Token counting with a structured output format in the Ruby SDK: possible?**

Yes. In the Anthropic Ruby SDK, `anthropic.messages.count_tokens` supports `output_config`, the parameter that `messages.create` uses to constrain Claude's response to a JSON schema. Pass it next to `model` and `messages`. In this example `Output` is a class that inherits from `Anthropic::BaseModel` and declares the fields you expect:

```ruby
result = anthropic.messages.count_tokens(
  model: "claude-sonnet-5-6",
  messages: [{role: "user", content: "give me some famous numbers"}],
  output_config: {format: Output}
)
```

The `output_config: {format: Output}` line is written exactly as it is in a `messages.create` call, so you can carry it over from the request you plan to send without stripping it out for the count.